**Q: Which binder-gauntlet checks can wait until the end if the schedule is squeezed?**

Five items come last in the time-short order of work of the binder-gauntlet skill, found in the anthropics/life-sciences repository. They are A10 (pose persistence), A11 (physics-lite interface metrics), B5 (protease exposure), B6 (stability proxies) and B9 (immunogenicity). They follow the controls, the per-round checks and the checks made before the final pick of binder designs. After them comes the write-up of the validation dossier. The skill attaches one firm condition to that stage: always leave time for dossier topic (9), "not checked and why". If the schedule runs out before one of these five checks is done, topic (9) is where the omission and its reason are recorded.